Code with Claude, Anthropic's site on claude.com, lists a session whose web address ends in "sf-rearchitecting-your-workflows-with-claude-code". Its pitch reads: "Stop babysitting your AI and start orchestrating it." According to the listing, the session is a walkthrough of the workflows that Claude Code engineers use to get the most out of the agent.